To read details of a Skill inside a Terraform configuration, install the provider published at `anthropics/anthropic`, which is the Anthropic Terraform provider and is currently a public beta, and declare the data source `anthropic_beta_skill`. No argument in its schema is marked required. The optional ones are `skill_id` for a Skill's identifier, `find_one_by` for a filter, and `betas` for additional `anthropic-beta` header values.

```terraform
data "anthropic_beta_skill" "lookup" {
  find_one_by = {
    source = "anthropic"
  }
}
```